`claude plugin validate .`, run from a Claude Code marketplace directory, reports errors and warnings on the marketplace file itself. It also validates every entry whose `source` is a local path. Problems found in those entries use the same wording as ordinary plugin validation messages, with the prefix `plugins[N] plugin.json →` added, where `N` is the entry's index.

```shell
claude plugin validate .
```